Finishing one limits form in the Claude Console doesn't mean both kinds of workspace limit are in place. Suppose an experimental Claude Platform workspace has just been given a cap on spending and should also have its API rate restricted. That second setting lives elsewhere, because the Console puts a workspace's spend limits and its rate limits on different pages.